The Prerequisites list in the Zoom plugin's Recording & Transcription guide has three items. Cloud recording has to be enabled on the Zoom account. The `recording:read` scope is required. A webhook endpoint is also needed for the `recording.completed` event. The guide, which covers downloading cloud recordings and accessing meeting transcripts, belongs to the partner-built Zoom plugin for Claude in Anthropic's `knowledge-work-plugins` repository.